**I'm new to Claude and a coworker said it can make me an actual spreadsheet, with working formulas. How does that work, and can my team touch it afterward?**

Your coworker is describing Claude Sheets, which the Claude changelog lists under the Artifacts feature. In any chat, you ask Claude for something like a tracker, a budget or a financial model, and Claude builds a working spreadsheet with tabs and formulas. The sheet stays editable after that first request: you, your teammates and Claude can all keep working on it together. One example shown with the announcement was a recruiting tracker that had stage dropdowns, people chips and a stacked bar chart.